**`paused.stop_details.resumption` in Python**

In the Python SDK, `stop_details.resumption` supplies the token for Resumable Messages (beta, Claude API). Read it when `stop_details.type` is `"max_tokens"`, `"server_timeout"` or `"pause_turn"`. If its type is `"available"`, append any complete blocks and resend the same request with the token. Here `paused` is the first request's final message, and `client` and `messages` are those that request used:

```python
resumption = None
if details := paused.stop_details:
    match details.type:
        case "max_tokens" | "server_timeout" | "pause_turn":
            resumption = details.resumption

if resumption and resumption.type == "available":
    if paused.content:
        messages.append({"role": "assistant", "content": paused.content})

    with client.beta.messages.stream(
        model="claude-opus-5-6",
        max_tokens=32768,
        messages=messages,
        resumption={"type": "enabled", "token": resumption.token},
        betas=["resumption-2026-10-08"],
    ) as stream:
        resumed = stream.get_final_message()
```